The bash tool definition in a Claude API request has a fixed input-token overhead that takes one of two values, set by the model. Claude 4.7 and later models, along with Claude Mythos Preview, are charged 325 additional input tokens. Claude 4.6 and earlier models are charged 244. The bash tool is the client tool through which Claude requests shell commands for an application to run, and a Python SDK request declares it like this:

```python
tools=[{"type": "bash_20250124", "name": "bash"}]
```